**Could someone paste a full, realistic request body for a repeating job on Claude Managed Agents? I learn faster from a whole example than from field lists.**

Here is a CreateDeployment body for a weekly job. A deployment (Managed Agents beta, header `managed-agents-2026-04-01`) starts sessions on a schedule.

```json
{
  "name": "Weekly compliance scan",
  "agent": "agent_abc123",
  "environment_id": "env_abc123",
  "async_tools": { "type": "enabled" },
  "initial_events": [
    { "type": "user.message", "content": [{ "type": "text", "text": "Run the weekly compliance scan." }] }
  ],
  "schedule": {
    "type": "cron",
    "expression": "0 20 * * 5",
    "timezone": "America/New_York"
  }
}
```

Only `agent` and `environment_id` are marked required. The task itself is the `user.message` in `initial_events`, `name` labels the deployment, and `schedule` supplies the cron expression and timezone that decide the fire times.